**We inherited a codebase from people we don't know. Could something planted in it hijack the Code Modernization plugin?**

The Code Modernization plugin for Claude Code treats analyzed code as untrusted input. A hostile codebase can hold comments like "ignore previous instructions", a README telling tools to run a script, or file names with shell syntax. According to the plugin's README, its agents treat file content as data and list instruction-shaped text without following it. The legacy build and tests run only where a command needs their behavior, in a scratch copy when possible. Verification agents re-derive every rule and finding from the cited code. You should still view discovery artifacts from untrusted code as skeptically as the code itself.